An Enterprise Admin API key's secret starts with `sk-ant-api01-`, and claude.ai displays it when you create the key for a Claude Enterprise organization. That display happens once: the full secret isn't shown a second time. Copy it right away and store it in your secrets manager, so that the program that calls the Admin API or the Compliance API can use it later.